In the morning, an in-house lawyer at a medical device company reviews a new engineer's employment agreement. After lunch he turns to a deal licensing the company's technology to a distributor. He asks why a review tool cannot simply record once, at setup, whether his company gives rights or takes them. The ip-clause-review skill, from the ip-legal plugin in Anthropic's anthropics/claude-for-legal repository, treats that question as per-document and not as a one-time setup answer. For each agreement, Claude is to establish which side the company is on for IP: granting, receiving or both. His day matches the skill's own illustration. In-house counsel reviewing an employment agreement is on the receiving side, and the same counsel reviewing an out-license that day is on the granting side. As the skill puts it, "The posture inverts." Each run of `/ip-legal:ip-clause-review` therefore settles the side afresh.